`httpx2.alias_httpx()` is meant for applications only. It changes what `import httpx` and `import httpcore` mean for the whole process, and it should never be placed in a library's import path on behalf of the people who use that library. A library upgrading to `anthropic` Python SDK 1.x, which uses the `httpx2` fork, edits its own imports so that objects bound for the SDK come from `httpx2`.

```python
# in a library module that uses httpx only for the SDK
import httpx2 as httpx
```